Running S&P Global financial skills outside Claude Cowork is explicitly invited by their authors. The skills rest on open standards (MCP) and were designed to function across different AI platforms and agent frameworks, and both they and the data layer beneath them are described as platform-agnostic. These statements come from the README of the S&P Global Plugin, whose packaging follows the Claude Cowork standard.